**Q: Is the `host.id` in Claude Code telemetry some hashed fingerprint that Claude Code generates?**

No. It is the operating system's own machine ID, exported without hashing. Claude Code v2.1.326 or later adds it when `OTEL_RESOURCE_INCLUDE_HOST=1` is set, and the value comes from a different place on each platform:

- On Linux, it is the contents of `/etc/machine-id`.
- On macOS, it is `IOPlatformUUID`.
- On Windows, it is the `MachineGuid` registry value.

When Claude Code can't read a machine ID, it omits `host.id`. A container whose image carries no machine ID is one such case. The attribute sits next to `host.name` in the resource block of metrics, events, and traces, not on metric datapoints.